Enterprise Frontier Safeguards (EFS) places the storage for inputs and outputs with either the company building a product on Claude or that company's customer. Once the data is delivered there, neither Anthropic nor the cloud provider keeps a copy. The party that brings the storage, called the storage owner, configures the access policies and audit logging and uses its own keys to encrypt the safety data.